**Set `maxProseWidth` to 30 in Claude Code. No effect. Why?**

Thirty is below the minimum. The `maxProseWidth` setting, which caps how wide the prose in Claude's responses runs, takes a whole number of terminal columns with a minimum of `40`. Claude Code ignores any other value, so 30 is ignored, and so is a fractional number such as 72.5. A valid entry looks like this:

```json
{
  "maxProseWidth": 80
}
```

The key is unset by default, in which case prose wraps at the terminal edge. Confirm your version too, because the setting requires Claude Code v2.1.282 or later. The cap doesn't apply to tables and code blocks, which keep the full terminal width.